An archivist's assistant is scripting questions to Claude about large scanned maps. He shrinks each scan before sending it and throws the big file away, so when Claude asks for a closer look, his code has only the reduced picture to enlarge.

The zoom-tool pattern in the Claude Cookbook, written for the Anthropic Python SDK, keeps two copies of every image. The full-resolution original is what the tool crops from. The pre-resized copy, produced by the notebook's `prepare_image()` helper, is what Claude actually sees, and its size defines the coordinate space of Claude's pixel values. The `zoom` function is defined inside the same scope and closes over both lists:

```python
originals = images
views = [prepare_image(image) for image in originals]

@beta_tool
def zoom(x1: int, y1: int, x2: int, y2: int, image_index: int = 0) -> list:
    """Zoom into a rectangular region of an image to see it magnified."""
    return handle_zoom(originals[image_index], views[image_index].size, x1, y1, x2, y2)
```

The `handle_zoom()` helper maps view coordinates onto the original, then crops and magnifies the region.